An independent consultant advises a family-run coffee roaster on its online shop. Before passing along suggestions from any tool, he wants to know whether the tool might point his client toward a particular company's product.

For WooCommerce Sales & CRO - Automations.app, a plugin that audits WooCommerce stores and helps plan popups, signup forms, email campaigns and cart recovery, the Claude marketplace listing answers this directly. It states: "Results may recommend a free signup for Poptin’s own service or mention its paid plans." Two possibilities are disclosed: a recommendation to sign up for Poptin's service at no cost, and a mention of the plans Poptin charges for. The word is "may," so the listing does not say this happens in every result. The consultant can tell the roaster about this disclosure when he shares the plugin's findings.